**I'd like to report what share of our staff never wrote instructions for Claude. Can I count the blanks from the Compliance API and divide by headcount?**

That figure could be wrong, and you couldn't measure by how much. The user preferences endpoint (beta, Claude Enterprise organizations only) withholds some members' instructions, for example after certain domain-claim outcomes, and the response has no marker for it. A withheld member and a member who never saved anything look identical: both are absent from the default list, and both show `null` for `conversation_preferences` and `cowork_global_instructions` with `include_unset=true`.

Neither an absence nor a `null` proves that someone has no instructions. You can count members with returned text, but label the remainder "unset or withheld".